**`human_review_exemption`**

`human_review_exemption` is the Enterprise Frontier Safeguards (EFS) feature on Claude Platform that lets a customer's traffic use a workspace with Anthropic Human Review turned off. It appears as a key in `programs.efs.features` on the customer's user profile, and its `status` has two possible values, `active` and `inactive`:

```json
"human_review_exemption": { "status": "active" }
```

An overall EFS status of `active` doesn't rule out `inactive` for this entry.